"Before you finish, verify your answer against [test criteria]" is a self-check instruction: a line added at the end of a prompt so that Claude tests its result. On current Claude models, such as Claude 4.6 and Claude Haiku 4.5, it catches errors reliably, especially in coding and math. Claude Opus 5 is the exception, and such lines should be removed from its prompts. It verifies its work well unprompted, and the instruction can cause over-verification, which adds tokens and latency.